**Q: I typed the result of `client.beta.deployments.run` as `BetaManagedAgentsDeployment`, like the other deployment calls. Is that the wrong type?**

Yes. In the Anthropic TypeScript SDK, running a beta Managed Agents deployment gives you back a deployment run, typed `BetaManagedAgentsDeploymentRun`, rather than the deployment object.

```ts
// POST /v1/deployments/{deployment_id}/run
client.beta.deployments.run(deploymentID, { ...params })
```

The method takes the deployment ID first and posts to the deployment's `/run` subpath. It stands apart from `create`, `retrieve`, `update`, `archive`, `pause` and `unpause`, which all return `BetaManagedAgentsDeployment`. The run type is the same one that `client.beta.deploymentRuns.retrieve(deploymentRunID, { ...params })` returns when you look up a single run.